A fleet-maintenance dashboard needs a status panel for the agent that plans van repairs. Its developer wants to know which stream carries that agent's own updates, and whether the helpers' streams exist from the first moment.

In Claude Managed Agents (beta), each agent runs in a session thread, a context-isolated event stream. The agent that the session runs reports its activity in the primary thread, which is the session-level event stream, so the status panel belongs there.

Other threads are created at runtime. They are spawned when the agent delegates work to subagents, and a workflow run (a program that the agent writes to run many agents in the background) creates threads too. The dashboard should therefore list and stream subagent threads as they appear. Workflows come with the `multiagent_20261001` type, which is not available on Amazon Bedrock.